Discovery, a declaration or an expert report can each supply evidence for an element that currently lacks it. For that reason, an element marked as a gap on a civil element chart is treated as a lead to pursue and not as a sign that the case is over; the chart points to where digging is needed. This guardrail is written into civil mode of the `/claim-chart` skill in Anthropic's claude-for-legal repository.